A command-line assistant for car mechanics answers diagnostic questions using `client.Messages.Create` in C#. Its author wants to handle the reply piece by piece as it comes in and fears that the request-building code will need a rewrite.

That code can stay. In the Anthropic C# SDK, `CreateStreaming` accepts a `MessageCreateParams` object, the same type that `Messages.Create` takes. What changes is the method name and the way the result is read: `await foreach` iterates over the chunks as they arrive.

```csharp
using System;
using Anthropic;
using Anthropic.Models.Messages;

AnthropicClient client = new();

MessageCreateParams parameters = new()
{
    MaxTokens = 1024,
    Messages = [new UserMessageParam { Content = "Why might a car stall at idle?" }],
    Model = Model.ClaudeOpus5_6,
};

await foreach (var message in client.Messages.CreateStreaming(parameters))
{
    Console.WriteLine(message);
}
```

Each pass through the loop receives one chunk of the response, which this version prints to the terminal.